**Do I have to wrap every handler in try/catch so Claude can recover?**

*Our team rule says every Agent SDK tool handler needs a try/catch, otherwise Claude can't recover from failures. Is that actually needed?*

Recovery doesn't depend on it. With Claude Agent SDK custom tools, a failure reaches Claude in one of two forms: an uncaught exception that the in-process MCP server converts into an error result, or an error result you compose yourself with `isError: true` (TypeScript) or `"is_error": True` (Python). In either form, Claude has the same options: retry the call, switch to another tool, or explain what went wrong.

The test to apply is whether the raw exception message gives Claude enough to act on. When it doesn't, catch the error in the handler and write a better message.